A repository's allowlist entries, and the domains that auto mode allows per command, stop counting in the Claude Code sandbox once strict allowlisting is active. What remains reachable for sandboxed commands is the combination of `allowedDomains` and domains taken from sandbox-applicable allow rules, or just the managed settings entries if `allowManagedDomainsOnly` is in force. The key that turns on this denial of unlisted hosts is `sandbox.network.strictAllowlist`.